**Q: Stuff I turned on in claude.ai keeps showing up in my Claude Code terminal. How do I keep those plugins and skills out?**

Two Claude Code settings cover this for terminal sessions. `syncClaudeAiPlugins` can stop Claude Code from loading the plugins enabled on your claude.ai account, and it also stops new ones from being downloaded. `syncClaudeAiSkills` can stop Claude Code from downloading the skills enabled on your claude.ai account.

Placement matters. Either key can go in your user file (`~/.claude/settings.json`), the local file (`.claude/settings.local.json`), or managed settings deployed by your organization. The project file `.claude/settings.json` is not a valid home for them, so use one of the other three.